Tax season is approaching for the owner of a video production studio who paid several freelancers and one editing company during the year. She wants to know which tax numbers will show up in the paperwork that Claude helps her organize. The answer is in the shared personal-data file of Anthropic's small-business plugin, small-business/shared/personal-data.md. It says that Social Security numbers, individual tax IDs and national ID numbers are never reproduced in any output, so her freelancers' personal numbers stay out of chat, spreadsheets and drafts. A business EIN on a 1099 is, in the file's words, "the one designed exception," so the editing company's EIN may appear on its 1099. The rule follows the file's general principle of using a personal field to do the work and never reproducing it.